**Scenario: from diligence findings to Day 30**

Suppose a private equity deal team has just closed an acquisition and asks Claude for a plan using the `value-creation-plan` skill from Anthropic's anthropics/financial-services repository. The skill's workflow has six steps, which are baseline assessment, value creation levers, EBITDA bridge, 100-day plan, KPI dashboard and output.

Work begins with the baseline. The team gathers the company's current revenue, EBITDA and margins, describes its organizational structure and capabilities, and collects key operational metrics for each function. It notes where the management team is strong and where it has gaps. It also lists the quick wins that diligence already turned up, such as a pricing change or an obvious cost cut.

Those topics return in the first phase of the 100-day plan, Days 1-30, which the skill titles "Stabilize & Assess". Management alignment and retention is handled by signing employment agreements and setting compensation. Quick wins in pricing and obvious cost cuts are pursued. The function-level view deepens into a detailed operational assessment by function. The phase also includes a customer communication plan and the setup of reporting and KPI dashboards.

If the team's draft list for the month consists mostly of cost reductions, one of the skill's notes applies. Quick wins matter for momentum and credibility, it says, but the plan should not over-rotate on cost cuts at the expense of growth. A second note concerns expectations: by the skill's account, most private equity value creation takes 12-24 months to appear in financials, and it asks planners to be realistic about timing.